**Q: How does the Agent SDK decide which conversations belong together? I want all of one project's chats to show up in one list.**

The `cwd` option of `ClaudeAgentOptions` decides it. In the Python Claude Agent SDK, `cwd` names the project directory a conversation belongs to, and the transcript is filed at `~/.claude/projects/<encoded-cwd>/<session-id>.jsonl`. Every call that uses the same `cwd` ends up in the same bucket, and `list_sessions(directory=...)` (v0.1.51 or later) reads that bucket afterward. Use one path for both:

```python
from pathlib import Path
from claude_agent_sdk import ClaudeAgentOptions, list_sessions

DEMO_DIR = str(Path("session_browser_demo").resolve())

opts = ClaudeAgentOptions(cwd=DEMO_DIR)        # pass to query()
sessions = list_sessions(directory=DEMO_DIR)   # read the same bucket later
```